**Q: ChEMBL connector in Claude: which tools does it expose?**

There are six primary tool calls, each reaching a different facet of EMBL-EBI's ChEMBL drug discovery database:

- `compound_search` finds molecules by name, ChEMBL ID or chemical structure.
- `target_search` queries biological targets such as proteins, enzymes and receptors.
- `get_bioactivity` retrieves quantitative activity measurements for compound-target interactions.
- `get_mechanism` returns curated mechanism of action data for approved drugs.
- `drug_search` finds approved drugs and clinical candidates by therapeutic indication.
- `get_admet` provides calculated molecular properties for assessing drug-likeness.

Three of the tools are searches, covering compounds, targets and drugs. The other three fetch activity, mechanism and property data.